EFS (Enterprise Frontier Safeguards), which keeps retained prompts and responses in customer-controlled storage, excludes protected health information (PHI). Traffic containing PHI must stay off EFS, and a Business Associate Agreement (BAA) with the cloud provider does not change that. A BAA with Anthropic has a different effect: when a company holds one, EFS is not currently available to its organization on Amazon Bedrock.